On a screen-share call, the developer of a greenhouse climate advisor is talking a colleague through making an AWS key for Claude. He needs the screens in order, with the right answer for each.

For customer-managed encryption keys (CMEK), the colleague opens the AWS KMS console, switches to the key's region, goes to **Customer managed keys** and clicks **Create key**. The wizard then runs:

1. **Configure key:** Symmetric; Encrypt and decrypt; under Advanced options, key material origin KMS and Single-Region key.
2. **Add labels:** an alias such as `anthropic-cmek`.
3. **Define key administrative permissions:** select nobody.
4. **Define key usage permissions:** select nobody, and add nothing under **Other AWS accounts**.
5. **Edit key policy:** click **Edit** and replace the whole policy with the prepared one.
6. **Review:** click **Finish**.

Afterward, the colleague opens the new key and copies its ARN for whoever adds it in Claude.